After moving his protocol project to a new laptop, a research coordinator wants to know which files must be present before Claude can write the statistics and operations sections.

In the clinical-trial-protocol skill from Anthropic's anthropics/healthcare repository on GitHub, those sections (8-11) come from Step 4, which lists six required files:

- `waypoints/intervention_metadata.json`, which must contain the `protocol_template` field from Step 2
- `waypoints/01_clinical_research_summary.json`
- `waypoints/02_protocol_foundation.md`, holding Sections 1-5 from Step 2
- `waypoints/03_protocol_intervention.md`, holding Sections 6-7 from Step 3
- `waypoints/02_protocol_metadata.json`, which must show step_3_status "completed"
- `scripts/sample_size_calculator.py`, used for the sample size calculation

Five of the six sit in the `waypoints` folder and one in `scripts`. Two also carry content conditions, so he should open both metadata files and check the template field and the status value.